**`pluginTrustMessage` and `prependPlugins`**

Two Claude Code settings in the plugins and skills group serve organizations. `pluginTrustMessage` adds the organization's own text to the plugin trust warning, and it can be set only in managed settings, the settings the organization deploys. `prependPlugins` runs the organization's mods before every mod that a user installs. Its scope is wider: it can go in user settings (`~/.claude/settings.json`) or managed settings, though not in project or local files.